**`run(context)` in Fusion connector scripts**

`run(context)` is the function every script sent to the Fusion connector must define, according to the CAD adapter reference in the Claude for Manufacturing plugin. Top-level code fails. The tool invokes `run()` on its own, so a script that also calls `run()` at the bottom executes twice, and a write runs twice. The reference's rule is "Define it; never call it." Return values are discarded, which leaves `print()` as the only output channel; any value needed back is printed.